**Q: I'm new to this plugin. Say one of my client's holdings doesn't match cleanly when Claude looks it up on the analytics platform. Does it take its best guess?**

It is told never to guess. In the /pre-meeting skill of Claude for Financial Advisors, the platform's security search resolves each position as `unique`, `ambiguous` or `none`. A `unique` result proceeds by its CUSIP, the 9-character security identifier. An `ambiguous` or `none` result is never guessed and never silently dropped. Claude instead offers you two choices: a proxy, meaning a stand-in security that you name yourself, or explicit exclusion, with the portfolio total visibly adjusted down by that position's value. The skill also has Claude say which of the two it is proceeding with.